**Every couple of weeks I work out what stock to reorder, write up the purchase orders, email suppliers and then enter it all in my books. Can Claude take that over?**

That routine matches the `/restock` skill in Claude's Small Business plugin, available on Pro, Max, Ultra, Team and Enterprise plans. `/restock` figures out what to reorder, drafts the purchase orders and the supplier emails, and logs them in your books. It does this by running two other skills from the plugin, `inventory-planner` and `ap-processor`, and it asks for your decision between steps. Claude shows you the result before anything sends. Type `/` in the chat bar and pick `/restock`, or describe the reorder job in plain English.